**Q: What do I end up with after the second step of the Prior Authorization Review Skill, and is it slow?**

Subskill 2 of the Prior Authorization Review Skill, in Anthropic's anthropics/healthcare repository, is named Decision & Notification, and the skill lists it as taking 1-2 minutes. It produces two outputs. One is `waypoints/decision.json`, which holds the final decision on the prior authorization request. The other is a notification letter for the healthcare provider, saved as `outputs/notification_letter.txt`.

For comparison, the skill lists 3-4 minutes for the step before it, Intake & Assessment, whose output is `waypoints/assessment.json`. When the workflow finishes, the user is offered three options: view the decision letter, start a new review, or exit.